Passing Thomson Reuters content from Claude to a third-party service whose main purpose is AI-driven legal, audit, tax, compliance, or accounting work is not allowed for users of the CoCounsel Legal connector. The route makes no difference: a direct handover, a tool, an agent, a model, or an interface such as a model context protocol (MCP) connection all fall under the rule. Such a recipient is called another "Professional AI Tool," and the prohibition comes from the connector's Usage Terms on its marketplace listing page.